An agent session that needs a GitHub repository or a file gets it through the session resources API of Claude Managed Agents (beta). The developer picks the resource type, `github_repository` for the repository or `file` for the file, and posts it to the session's `/resources` path, `/v1/sessions/{session_id}/resources`. The operation's name is AddResource. Check the environment type before relying on it, since a self-hosted environment (`type: "self_hosted"`) refuses both of these resource types.